An automation engineer's script edits the identity providers his Anthropic organization trusts. It logs only the status number when something fails, so a refused request shows up as a bare 403 with no way to tell which failure it was.

The Claude API's Update Federation Issuer endpoint, `POST /v1/organizations/federation_issuers/{federation_issuer_id}`, updates the record of a trusted external OIDC provider and requires an OAuth access token with the `org:admin` scope. Like any method, it can return the general HTTP errors. It also has an error code of its own: `sandbox_egress_restricted`, which comes with HTTP status 403. That code is the value of `error.details.error_code` in the response body. His error handler should read the body, log `error.details.error_code` next to the status, and check it for `sandbox_egress_restricted`.